"The path to an AI-native SDLC" (Anthropic, December 17, 2026) lists six prerequisites that should be true for at least one team before Step 1, agreeing on overall targets:

1. The team uses Claude Code on real work every week.
2. Agents can read and check the codebase and ticket systems.
3. Claude Code sessions export telemetry to a system the organization already monitors.
4. Limits are set on what agents can reach.
5. The team is set up technically for success.
6. A directly responsible individual (DRI) or a specific team owns the rollout, with a senior leader as champion.